**Tagging a project in the new projects experience**

When a claude.ai project is a single ongoing conversation with Claude coordinating related work, it belongs to the new projects experience, and its URL holds the ID that project tag requests need. Open the project and take the text following `/project/`, stopping at a question mark if there is one. The result begins with `chan_`. Pass it as the project ID, just as you would a `claude_proj_` ID, for example to `client.beta.organization.apps.projects.tags.retrieve` in the Python SDK. These Admin API endpoints are in beta for eligible Claude Enterprise organizations.